**Q: A teammate says we'd have to merge our projects into a monorepo because a Managed Agents session mounts just one GitHub repo. True?**

Your teammate is mistaken. A Claude Managed Agents session (beta) can mount several repositories. In the Go SDK the session's resources are a slice, and each additional `OfGitHubRepository` entry mounts another repository alongside the others. Give every entry its own `URL` and `MountPath`, and set `AuthorizationToken` on each entry:

```go
resources := []anthropic.BetaSessionNewParamsResourceUnion{
    {OfGitHubRepository: &anthropic.BetaManagedAgentsGitHubRepositoryResourceParams{
        URL:                "https://github.com/org/frontend",
        MountPath:          anthropic.String("/workspace/frontend"),
        AuthorizationToken: "ghp_your_github_token",
    }},
    {OfGitHubRepository: &anthropic.BetaManagedAgentsGitHubRepositoryResourceParams{
        URL:                "https://github.com/org/backend",
        MountPath:          anthropic.String("/workspace/backend"),
        AuthorizationToken: "ghp_your_github_token",
    }},
}
```

Set `Resources: resources` in the `anthropic.BetaSessionNewParams` that you pass to `client.Beta.Sessions.New`.